**I'm writing my own computer use tooling for a high-resolution monitor. What resolution should the model see, and what happens to click positions?**

For developers implementing computer use themselves, the Anthropic Computer Use Demo README recommends XGA resolution, 1024x768. On a display with a higher resolution, it advises three steps:

1. Scale the image down to XGA.
2. Let the model interact with this scaled version.
3. Map the coordinates back to the original resolution proportionally.

The model works with the 1024x768 image, and your tool converts its coordinates to positions on the real screen. The demo's `computer` tool shows both image and coordinate scaling.